**Who does what: dividing the work in a federated Claude API deployment**

Workload Identity Federation (WIF) replaces a static Claude API key with short-lived tokens derived from your identity provider (IdP). Four parties share the work at runtime.

**The identity provider** issues a JWT, a signed token describing the workload. Most platforms already make one available: Azure through the Instance Metadata Service (IMDS), Google Cloud through its metadata server, Kubernetes through a projected service-account token, and GitHub Actions through its OIDC endpoint. The provider is named in the `iss` claim, and the individual workload is identified by `sub` and other claims.

**The Anthropic SDK** exchanges that JWT for an Anthropic access token, sends the token on every request, and reruns the exchange before the token expires.

**Application code** has the smallest job. It constructs the client without an API key and calls the API as usual, with no refresh loop of its own. For production, Anthropic recommends constructing the client with no arguments.

**The deployment pipeline** makes that zero-argument client work. It ships an identical container image to every environment and supplies five variables per environment: `ANTHROPIC_ORGANIZATION_ID`, `ANTHROPIC_WORKSPACE_ID`, `ANTHROPIC_SERVICE_ACCOUNT_ID`, `ANTHROPIC_FEDERATION_RULE_ID` and `ANTHROPIC_IDENTITY_TOKEN_FILE`. It should also leave `ANTHROPIC_API_KEY` unset, because that variable silently overrides the federation variables.

One responsibility stays with the people who operate the IdP. Federated authentication cannot be stronger than the provider signing the JWT. Short-lived tokens reduce what a leak can cost, yet WIF by itself is not a complete security solution. The IdP's own controls, including audit logging, conditional access and workload identity binding, should run alongside it to provide defense in depth.